**Q: Access to Claude Enterprise MCP tunnels just came through, yay! I was going to start by adding the connector. Good first move?**

The connector comes last. Connecting a private Model Context Protocol (MCP) server to claude.ai goes in this order:

1. An Owner (a member with the Owner or Primary Owner role) opens **Organization settings > Tunnels** at `https://claude.ai/admin-settings/tunnels` and creates the tunnel along with its tokens.
2. Your infrastructure team takes those tokens and runs the tunnel stack, a few containers from Anthropic's published images, inside your network.
3. The Owner adds the connector under **Organization settings > Connectors**.

Test from Claude afterward. Only Claude can send requests to the tunnel's domain, so a browser or `curl` won't work.